Missed instructions, unfinished work and quality below the bar are signs that Claude's default setup is giving too little. Long waits, long answers and unrequested extras are signs that it is giving too much. Either way, there are two things to change. One is the model, which fixes the capability level, with Opus or Fable as larger options and Sonnet as a less capable one. The other is the effort level, meaning how hard the selected model works. A user finds both in the model menu beside the send button.